# Decision guide: SPIRE setup choices for Claude API federation

Connecting SPIRE workloads to the Claude API through Workload Identity Federation involves several choices that depend on where things run. A registration entry maps a workload's runtime selectors to its SPIFFE ID, and a JWT-SVID is the signed token that carries that ID.

**Does the workload run outside Kubernetes?** Identify it with host-level selectors such as `unix:uid:1000`. The `unix:path` selector is another option, on the condition that the agent's unix workload attestor configuration sets `discover_workload_path = true`.

**Should the entry match one node or the whole cluster?** Using a node's auto-generated agent ID as `parentID` limits the entry to that node. When the workload may be scheduled anywhere, make a node alias the parent, and the entry will match on every node.

**Do you run spire-controller-manager?** If so, the `ClusterSPIFFEID` custom resource can declare entries, replacing direct calls to `spire-server entry create`.

**How should the OIDC Discovery Provider get the bundle?** This helper publishes the trust domain's discovery document and signing keys, and it has two connection options:

| Block | Connects through | Notes |
|---|---|---|
| `server_api` | SPIRE Server's API socket | The socket is privileged |
| `workload_api` | A SPIRE Agent's Workload API | Takes `socket_path` and `trust_domain` |

Pick `workload_api` if the provider ought not to have Server API access, or if its node has no way to reach the Server.

**Where does spiffe-helper run?** This utility fetches the JWT-SVID into a file and renews it. Kubernetes deployments run it as a sidecar container. A VM or bare-metal host runs it as a system service beside the workload, with the two pointed at a shared directory.